`AADSTS500011` ("resource principal not found") is an Entra error that can appear during Claude Desktop bootstrap sign-in, the step in which a user signs in so the app can fetch configuration from the organization's bootstrap server. It most likely means the Entra app registration has no Application ID URI. To fix it, set an Application ID URI for the registration under **Expose an API**.